**Can I just turn on HD video or background blur in the Zoom Video SDK for Web, or is there a step first?**

Check support first. The singleton hierarchy guide in the Zoom plugin (Anthropic's knowledge-work-plugins repository) says to test a feature before using it. HD video, virtual backgrounds and video processors, which apply custom effects, each have their own check on `stream`, the object from `client.getMediaStream()`:

```javascript
if (stream.isSupportHDVideo()) {
  await stream.startVideo({ hd: true });
}

if (stream.isSupportVirtualBackground()) {
  await stream.updateVirtualBackgroundImage('blur');
}

if (stream.isSupportVideoProcessor()) {
  const processor = await stream.createProcessor(params);
  await stream.addProcessor(processor);
}
```

A processor takes two steps: create it with `createProcessor(params)`, then add it with `addProcessor(processor)`.